Fast mode is not offered for every Claude model or on every platform. For Claude Opus 5 it is available on the Claude API only. Claude Opus 5.6 and Claude Sonnet 5.6 have no fast mode unless Anthropic's docs list it. Those two current models are also without 300K batch output, so a batch workload cannot count on that output size with them.